**Q: Claude Approvals `reuse` key: which forms are valid, and what does each keep?**

On a rule in `.claude/approvals.yml`, `reuse` says what still counts after a push that changes the diff. It has four forms:

- `seats: <condition>`, nested under `reuse`, can keep people's approvals.
- `<classifier>: <condition>`, also nested, can keep that classifier's earlier answer.
- `reuse: <condition>` can keep people's approvals, plus earlier answers from the classifiers that the rule reads or lists under `advisory`.
- `false` keeps nothing once a push changes one of the rule's files. Some approvals and answers can still count even without `reuse`, for example an approval when the diff returns to the version it was given on.

In an override, which changes its rule while its own `if` is true, `reuse: unset` removes the rule's `reuse` value.